**Q: My Workers-hosted MCP server calls an upstream API that needs a key. I believe I store it through Wrangler and pick it up from `env`. Correct?**

Correct. The Cloudflare Workers reference in the `build-mcp-server` skill, from Anthropic's mcp-server-dev plugin, handles secrets such as upstream API keys in two steps. First, store the secret from the command line:

```bash
npx wrangler secret put UPSTREAM_API_KEY
```

Second, read it as `env.UPSTREAM_API_KEY` inside `init()`. That is the async method on your class extending `McpAgent`, Cloudflare's wrapper for MCP servers, and it is the same method where tools are registered with `this.server.registerTool()`.